**Review season is coming up. Could I run a Claude smart report on my team to see who's pulling their weight and use it in ratings?**

Don't use them for that. Smart reports on Claude Enterprise weren't designed to evaluate individual performance or to support employment decisions, and they should not be used for either. Their purpose is to help your organization understand how Claude is being adopted and to plan its investment in Claude. Appropriate uses include seeing which kinds of work the team brings to Claude, what that work costs at list price, where sessions hit friction, and which repeated patterns could be packaged as shared skills.